**Q: I called `tools/call` on an MCP server that supports Tasks and didn't get my tool output back. How do I tell it's a task, and is it safe to start polling right away?**

Check for `resultType: "task"`. That value marks a `CreateTaskResult`, which is what a server using the MCP Tasks extension returns when it decides to run a supported request, such as `tools/call`, as a task. It contains four things: a `taskId`, the task's initial status, a TTL (time to live), and a suggested polling interval.

The task already exists when you see this response, because the server durably creates it before sending the reply. Poll it with `tasks/get` and the `taskId`, keeping to the suggested interval.